**Pull request: structured logs for Claude's file operations**

**Summary.** Our service calls the Claude API with the code execution tool, whose `text_editor_code_execution` sub-tool views, creates and edits files in a sandbox, and whose `bash_code_execution` sub-tool runs shell commands. This change writes one log row per file operation and one per tool error.

**File operations**

| Result `type` | Fields logged |
| --- | --- |
| `text_editor_code_execution_view_result` | `file_type`, `num_lines`, `start_line`, `total_lines` |
| `text_editor_code_execution_create_result` | `is_file_update` |
| `text_editor_code_execution_str_replace_result` | `old_start`, `old_lines`, `new_start`, `new_lines`, `lines` |

A view result also has a `content` field, which we leave out to keep rows short. For creates, `is_file_update` lets us label the row "already existed" or "new file". For edits, `lines` is already a diff, so it is stored verbatim.

**Errors.** An error arrives in the tool result block's `content` with an `error_code`. In the Bash case, a `bash_code_execution_tool_result` holds, for example, `{"type": "bash_code_execution_tool_result_error", "error_code": "unavailable"}`. The new enum lists all six codes:

| Code | Raised by | Meaning |
| --- | --- | --- |
| `unavailable` | either sub-tool | tool temporarily unavailable |
| `execution_time_exceeded` | either sub-tool | call ran past the maximum execution time |
| `invalid_tool_input` | either sub-tool | invalid parameters were given to the tool |
| `too_many_requests` | either sub-tool | tool usage rate limit exceeded |
| `output_file_too_large` | bash only | command output over the maximum size |
| `file_not_found` | text editor only | view or edit of a nonexistent file |

**Reviewer note.** Since four codes are common to both sub-tools, each error row also records the block type, so the dashboard can show which sub-tool failed.